**`startScreenShare`, `shareSource`, `record` and `showRecordFunction` (Zoom Meeting SDK Web Client View)**

`ZoomMtg.startScreenShare({})` begins screen sharing in the Zoom Meeting SDK Web Client View, and `ZoomMtg.shareSource` shares one specific source, for Electron. On the recording side, `ZoomMtg.record` starts recording with `record: true` and stops it with `false`. `ZoomMtg.showRecordFunction` shows or hides the record button according to its `show` flag. `ZoomMtg` is the Client View's global API object.

```javascript
ZoomMtg.startScreenShare({});
ZoomMtg.shareSource({ source });
ZoomMtg.record({ record: true }); // or false
ZoomMtg.showRecordFunction({ show: true });
```